Two headed sections, one for reasoning and one for the reply, come from handling two kinds of event in a stream from the Claude API TypeScript SDK. Headers are printed when a block opens, and the body is written as deltas come in. The opening event is `content_block_start`, whose `content_block.type` is `"thinking"` or `"text"`. The body event is `content_block_delta`, where a `thinking_delta` supplies `delta.thinking` and a `text_delta` supplies `delta.text`.

```typescript
for await (const event of stream) {
  if (event.type === "content_block_start") {
    if (event.content_block.type === "thinking") console.log("\n[Thinking...]");
    if (event.content_block.type === "text") console.log("\n[Response:]");
  } else if (event.type === "content_block_delta") {
    if (event.delta.type === "thinking_delta") process.stdout.write(event.delta.thinking);
    if (event.delta.type === "text_delta") process.stdout.write(event.delta.text);
  }
}
```